Anthropic's Small Business plugin contains a hiring-screener skill that frames answering every job applicant as "reputation management, not courtesy" for a small business. Its reasoning is that a candidate who never heard back tells people, and in a trade in a mid-size town the story reaches the exact person the owner wants to hire next year. The skill also calls replying cheap, since three drafted messages, an invite, a hold and a decline, cover the entire field of applicants.